**What should I actually be able to do after finishing AI Fluency for Scientists?**

Claude Academy's AI Fluency for Scientists (beta) course names three abilities you should have by the end. The first is getting help with the analysis of sensitive data without sharing the data itself. The second is asking for answers you can check, meaning the code, the assumptions and the sources are shown alongside the result. The third is handing off a whole workflow to an AI and then testing whether you can trust what comes back.